Claude for Financial Services, Anthropic's package for financial firms, supports investment bankers by building pitch materials directly in PowerPoint and Excel. The outputs are pitch books, comps tables (comparisons with peer companies), and CIMs (confidential information memorandums). According to Anthropic, Claude assembles the analysis and the formatting, while the banker controls the narrative and the valuation calls.